**Suggested prompt for generating a Claude tool schema**

The suggested prompt for having Claude write a tool schema, meaning the JSON definition of a function that Claude can call, reads:

```
Write a valid JSON schema spec for the purposes of tool calling for this function. Follow the best practices listed in the attached documentation.
```

It is sent with two other items: the tool function, and Anthropic's tool use documentation. The wording is a suggestion, and something similar also serves.